When a contractor is paid through PayPal, two forms may overlap: the 1099-NEC that the business would issue and the 1099-K that PayPal issues. An Anthropic sample for tax year 2024 says PayPal sends the 1099-K to contractors who receive USD 600 or more in goods & services payments. Whether that satisfies the reporting obligation, or a 1099-NEC remains necessary, is left for the accountant to confirm. This is the payment processor note in the year-end 1099 example of tax-season-organizer, a Small Business plugin skill.